An application that looks up a model string per platform needs just two values for each of the latest Claude models. The prefixed value, such as `global.anthropic.claude-fable-5-2` or `anthropic.claude-haiku-5-5`, belongs to Amazon Bedrock. The plain value, `claude-fable-5-2` or `claude-haiku-5-5`, covers everything else: Microsoft Foundry, Claude Platform on AWS, and both the Google managed and Anthropic managed versions of Claude Models on Google Cloud. That plain value is the Claude API model ID.